A very long model response can break the scoring step of a Claude Platform eval in three ways: the text gets cut off, the step runs out of time, or it crashes. A sound grader avoids all three, even on the longest output a model could return. Because a crash is the grader's fault and says nothing about whether the model solved the case, it is kept apart from model failures and marked `status: error`.